Reading the planes of raw video in a Zoom Meeting SDK app on Linux means calling `GetYBuffer()`, `GetUBuffer()` and `GetVBuffer()`, with `GetAlphaBuffer()` for the alpha channel; each returns a `char*`. Width, height and total buffer length come from `GetStreamWidth()`, `GetStreamHeight()` and `GetBufferLen()` as `uint32_t` values. The rotation angle arrives as an `int` from `GetRotation()`. According to the partner-built Zoom plugin's Linux reference, these eight methods are provided by the class `YUVRawDataI420`.